The namespace for `cma-sandboxes`, Anthropic's Helm chart that runs one Claude Managed Agents (beta) sandbox pod per session, is your own, and you prepare it ahead of the install. Apply Restricted Pod Security Standard labels to it. Create a Secret in it that contains the environment ID and the environment key. Provide the TLS certificate for the dispatcher, the chart component that polls the environment's work queue and starts pods. The install guide on GitHub has the setup steps for each kind of cluster.